# What happens between a `left_click` request and the pixels on screen

Claude's computer use tool, declared in a Messages API request as `{"type": "computer_toolset_20260801"}` with no beta header, lets Claude operate a desktop that it never touches directly. One click shows how the parts cooperate.

Suppose a response holds a `tool_use` block named `left_click`, with `"toolset_name": "computer"` and the input `{ "coordinate": [640, 60] }`. Nothing has been clicked yet. Claude has no direct connection to the computing environment, so the block is only a request addressed to the developer's application.

The application receives the block and hands it to its tool implementations. These are pieces of integration code that convert abstract requests, such as "move mouse" or "take screenshot", into real operations in the virtual environment. Here the operation is a mouse click at the given position.

The click lands on a virtual display. An X11 display server using Xvfb renders the desktop, accepts the mouse and keyboard actions, and supplies the picture that Claude receives as screenshots.

Afterwards the application captures the outcome, which may be a screenshot or a command's output, and returns it to Claude. For a click, a short text acknowledgment such as `OK` is enough.

A program called the agent loop carries these messages in both directions and repeats the cycle: Claude requests actions, the application runs them, and the results travel back. That loop is the core of a computer use integration.

All of this belongs in a sandboxed computing environment, which computer use requires so that Claude can work safely with applications and the web. Anthropic's reference implementation gets its security and isolation from a Docker container, with port mappings that let a developer view the environment and interact with it.